After asking Palmate for a change to a bot or project, a user may want to know where that change request stands. The Palmate plugin for Claude lets the user check this from Claude, through a command separate from `/change-request`, the one that asks for the change. Status is checked with the following command:

```
/request-status
```